A list of scripts, references and assets to bundle is what turns a set of usage examples into the contents of a Claude skill. To reach that list, the author works through every example, thinks about carrying it out from scratch, and notes which reusable resources would be helpful when doing the same workflow again and again. In the skill-creator guide, kept with the plugin-dev plugin in anthropics/claude-plugins-official, this analysis is Step 2 of the Skill Creation Process.